A data analyst wants to replace an old plugin with a near-identically named one from a colleague. Claude Code blocks the install with `"<plugin>" was not installed: it would share its folder with "<other>"`, followed by `Only one of the two can be installed.` His first idea is to find the folder and clear it by hand.

Claude Code offers a direct route. The two plugin ids map to the same folder on disk, and when the other plugin is already installed, the message names what removes it: a `claude plugin uninstall` command, or the uninstall step in `/plugin`. He runs the one it names, then repeats the install:

```shell
claude plugin install <name>@<marketplace>
```

This fix applies when the other plugin is already installed. If both ids arrive in a single install, a marketplace maintainer has to rename one.